Did last night's scheduled Claude Managed Agents run get as far as creating a session? Two webhook types answer that. If a session was created, the type is `deployment_run.succeeded`. It confirms creation only, so the next steps are to fetch the deployment run, read its `session_id` and subscribe to the session events to watch the work itself. If no session was created, the type is `deployment_run.failed`, and the same fetch yields `error.type` and `error.message` to explain what went wrong.